# What a cached Claude API agent can do with no beta headers

Some teams prefer to ship without beta features. Prompt caching on the Claude API is a prefix match, so the goal is to steer the conversation without altering earlier content. Four techniques serve that goal with no beta header.

**New standing instructions.** Rewriting the top-level system prompt invalidates the system and messages caches. Append a system message to `messages` instead:

```json
{"role": "system", "content": "From now on, answer in bullet points."}
```

This form is available on Claude Haiku 5.5, Sonnet 5.5 and 5.6, Opus 4.8, 5, 5.5 and 5.6, Fable 5, 5.1 and 5.2, and Mythos 5, 5.1 and 5.2.

**Reminders for a single turn.** Injecting a reminder and deleting it on the next request edits the cached history. The purpose-built replacement, a system message with `clear_at: "next_user_message"` that remains in the transcript, runs on the models just listed but sits behind the `mid-conversation-system-clear-at-2026-08-21` beta header. Without that header, place the reminder as a text block after the `tool_result` blocks in the user message, and keep every earlier copy where it is.

**An explicit effort setting.** Putting the model's default value in `output_config.effort` is equivalent to leaving the field out, so the default can be pinned without losing cached tokens.

**Cheaper work.** Caches are model-scoped, and a model switch has no cache-preserving form, with or without a beta. Leave the main loop on one model and spawn a subagent for the sub-tasks that a cheaper model can handle.